**Q: I put `"!pr/authors"` in our Claude Approvals policy, so nobody who helped write the change can approve it, co-authors included. Right?**

Not quite. In a `seats` set, which lists who can supply the required approvals, `"!pr/authors"` excludes the known authors only. Those are the accounts that GitHub names as having written a commit, pushed a commit, or opened the pull request.

Two kinds of contributor can still approve. One is a person named only in a `Co-authored-by` line. The other is a person whose agent wrote and pushed the commits and opened the pull request under a different account. There is also a gap for forks: on a fork's pull request, Claude Approvals can miss who pushed.